Anthropic's finance plugin sits in the GitHub repository anthropics/knowledge-work-plugins. With it, Claude preps journal entries, reconciles accounts, generates financial statements, analyzes variances, manages close and supports audits. The plugin's connectors, which wire Claude to external tools, number five: Snowflake, Databricks, BigQuery, Slack and Microsoft 365.